Where a proxy, client certificate or CA variable belongs depends on what kind of session will use it. Cowork on your machine takes it from managed settings. The Code tab on a third-party provider accepts managed settings or `~/.claude/settings.json`. Both of those cases need Claude Code v2.1.217 or later. A Code tab session signed in through claude.ai, whether local, SSH or WSL, accepts any settings file. These placements apply to the proxy variables and the `CLAUDE_CODE_CLIENT_*` and `NODE_*` TLS variables in Claude Desktop.